Gareth, a site reliability engineer, has an administrator key for his company's Anthropic organization. His Terraform run can read where telemetry is sent, but it can't add a new place. He also has service accounts to create next and wonders whether the key will be enough.

The Anthropic Terraform provider has a specific rule for telemetry destinations. They need a profile with the `org:admin` scope. An Admin API key can read telemetry destinations, but it can't create, change, or delete them, which matches what Gareth saw.

Service accounts and federation also need a profile with the `org:admin` scope, and the provider's docs list no Admin API key option for them. Gareth switches to an `ant` CLI profile with that scope and names it with the `profile` argument in his `provider "anthropic"` block.